A cited quote or pattern and a High, Medium or Low confidence rating accompany every voice attribute in guidelines generated by the Brand Voice plugin, built by Tribe AI for Claude Cowork. Three further fields join those two: the attribute's meaning, the way it appears in content, and what to avoid, which is the opposing "We Are Not" quality written out at greater length. The plugin's guideline template collects these five fields for each "We Are" attribute under the heading Voice Attributes Detail.